**Update order for the self-hosted Agent Proxy and its runners**

The self-hosted Agent Proxy is updated before its runners: first every copy of the proxy, and only then the runners whose sessions go through it. A runner is updated by replacement. Swap it for one that has the new Claude Code, then check that the new runner uses the proxy. Replacing a runner while it is running interrupts its sessions.